As a favor, a pipeline developer at an animation studio builds a storyboard helper for one director and plans to drop it by script into the director's own private collection of Claude add-ons.

The Claude Enterprise Plugins API does not deliver there. A marketplace with the `manual` source takes uploaded plugins, but uploads through the API are limited to `manual` marketplaces that the organization owns. A member's personal `manual` marketplace gets its uploads in claude.ai, so the director would need to add the package there.

The alternative is `POST /v1/organizations/plugins` with an Enterprise Admin API key that has `write:plugins`. If the request names no marketplace, the plugin lands in the organization's library marketplace, an organization-owned `manual` marketplace. It is created the first time something is uploaded to it. The result is an organization-owned plugin, with installation settings deciding who can use it.